An engineering manager wants a checklist his team can follow through a whole project with Claude Code, so that gaps in their understanding get caught at each stage.

"A field guide to Claude Fable 5" lists the patterns its author uses to uncover unknowns, which are the differences between what Claude is given and the real conditions of the work. They are grouped by phase:

- **Pre-implementation:** blind spot pass, brainstorms and prototypes, interviews, references, and an implementation plan.
- **During implementation:** implementation notes.
- **Post-implementation:** pitches and explainers, and quizzes.

The grouping follows the author's finding that working with Claude Fable 5 means discovering unknowns before, during and after implementation, since planning ahead isn't always enough. The manager can place each pattern at the matching point in the team's schedule.